Session threads for a dynamic workflow run are created by the server in Claude Managed Agents (beta), as the run's workflow needs them. A thread is a context-isolated event stream with its own conversation history, and each of a run's threads runs one agent. The client has no thread-creation step to perform. The agent in a thread is either listed in `workflows.predefined_agents` or defined by the workflow, and when nothing is listed the workflow defines every agent that it runs.